**How to run the sample evaluation in the "Tool evaluation" notebook**

These steps reproduce the example in the Claude Cookbook's "Tool evaluation" notebook (September 10, 2025), which uses the Anthropic Python SDK with `claude-sonnet-4-6`. Run the earlier cells first so that the agent loop, the helper functions, the `calculator` function and `run_evaluation` are defined.

**1. Define the tool schema.** The example has one tool, which accepts one required string called `expression`:

```python
calculator_tool = {
    "name": "calculator",
    "description": "",
    "input_schema": {
        "type": "object",
        "properties": {"expression": {"type": "string", "description": ""}},
        "required": ["expression"],
    },
}
```

**2. Supply the task file.** `evaluation.xml` contains `task` elements, each with a `prompt` and an expected `response`.

**3. Start the run and print the outcome.**

```python
tools = [calculator_tool]
report = run_evaluation(eval_path="evaluation.xml", tools=tools)
print(report)
```

`run_evaluation` has the signature `run_evaluation(eval_path: str, tools: list[dict[str, Any]]) -> str`. Given an XML file path and a list of tool definitions, it puts every task through those tools and returns the report text. The report is a return value, so the final `print` is what displays it.

**4. Check the progress output.** The notebook's sample run logged `📋 Loaded 8 evaluation tasks` and then `Processing task 1/8` through `Processing task 8/8`. All eight tasks have numeric answers: compound interest, a projectile's distance, a sphere's surface area, a population standard deviation, a pH value, a monthly mortgage payment, a photon's energy and the larger root of a quadratic. Most prompts state the format wanted, for example "Round to 2 decimal places."